A release manager named Tobias opens his editor on the morning of a deployment and types, "Show me last night's test runs." He has not said which project he means, and nothing earlier in the chat identifies one.

For this case, the testdino-health skill in the TestDino plugin (anthropics/claude-plugins-community on GitHub) sets an order of operations. It tells Claude to always call TestDino's `health` tool first, before any other TestDino tool, when the project context is ambiguous. It also tells Claude to start with `health` before project-specific TestDino actions if the `projectId`, the identifier of a TestDino project, is unknown.

Both conditions hold for Tobias's request. `health` comes first because it confirms organization access and project access, which is where the missing `projectId` can be found. Under the skill's instructions, the lookup of test runs waits until `health` has been called.